**Q: No penalty for filing lots of content reports about Claude, right? The worst case is that they get ignored?**

That isn't quite right. Anthropic reserves the right to suspend the processing of notices from users who frequently submit notices that are manifestly unfounded, meaning plainly without basis. A parallel rule covers content itself: Claude users who frequently provide manifestly illegal content may be suspended. The two consequences differ. Repeatedly supplying clearly illegal content can get the user suspended, while repeatedly sending clearly baseless notices can stop that user's notices from being processed. Both rules are worded around frequent behavior, and Anthropic provides a warning before suspension.